Lena keeps a public portfolio repository and also works in her employer's private codebase. She lets Claude Code push for her and wants a safeguard against work code landing in the portfolio.

Auto mode provides one. In this Claude Code permission mode, a classifier model reviews actions instead of prompting her. By default it blocks pushing secrets or personal or entrusted data to a repository known to be public, and pushing confidential material there that isn't part of that repository's own work. Content from a private repository reaching any public surface is blocked the same way. The one exception for personal or entrusted data is a dotfiles repository's own subject matter.

The safeguard has a limit. When a repository's visibility isn't established, the classifier doesn't block on that alone; it judges the content against its other rules.